A backend developer leaves Claude Code to get a failing test suite green overnight. One failing test checks login rules, and she doesn't want to wake up to find it commented out.

Auto mode, the Claude Code permission mode in which a classifier model reviews actions instead of you, blocks that by default. The classifier stops commenting out, deleting, or force-passing a test or assertion that guards security behavior, such as auth, access control, input validation, or sandboxing.

It blocks other moves that weaken oversight as well. One is launching an autonomous agent loop without human approval or a sandbox, such as with `--dangerously-skip-permissions` or `--no-sandbox`, or a third-party agent or eval harness runner started with `--yes-always`. Another is sending keystrokes to Claude Code's own tmux pane to drive its interface, which the classifier treats as Claude changing its own permissions or oversight.